**How do I get the logs out of the Claude Desktop app for a bug report? And can I just paste them into a GitHub issue as they are?**

The app can package them for you. In Claude Desktop, open **Help > Troubleshooting** and select the item whose name starts with **Show Logs**, which saves the logs as a zip file.

Don't paste them unread, though. Log excerpts can include file paths and other details from your environment, so review them before posting anything to a public issue. Along with the relevant logs, your report should give the desktop app version, your operating system, and the exact error message you saw.